A beekeepers' association runs a question bot over its old newsletters, stored as text files. The volunteer who built it pastes the newsletters into the prompt and begs Claude to "say which issue this came from," then tries to parse the answer with regular expressions.

The Claude API has had a purpose-built route since January 23, 2025. On that date Anthropic launched citations, a capability that lets Claude provide source attribution for information. The same release added two document types to the Messages API: plain text documents and custom content documents.

For the association, the newsletters are already text, so they can go into the Messages API request as plain text documents instead of being pasted into the prompt. Citations then handle the attribution that the volunteer was trying to coax out through wording.